**The Zoom AI Services API reference in the Zoom plugin**

Anthropic's knowledge-work-plugins repository on GitHub contains a partner-built Zoom plugin, a Claude plugin for planning, building, and debugging Zoom integrations. One of its REST API reference files, `skills/rest-api/references/ai-services.md`, is titled "Zoom AI Services API". The file describes itself as the authoritative endpoint inventory for AI Services / Scribe, and it mirrors the official Zoom API Hub OpenAPI document for that product area.

The reference names the OpenAPI JSON that it treats as canonical:

https://developers.zoom.us/api-hub/ai-services/methods/endpoints.json

It also gives the base URL of the API as `https://api.zoom.us/v2`.

The inventory is small. According to the reference, the current OpenAPI surface is focused on Scribe, and it consists of 6 endpoint operations spread over 4 path templates. An operation is one HTTP method on one path, so a single path template can carry more than one operation, which is why there are more operations than templates. The document has only 1 tag, Scribe, and all 6 operations are filed under it.

The file is meant for endpoint discovery and inventory: finding out which methods, paths, summaries, and operation IDs exist. For guidance on workflow, webhooks, and mode selection, it sends the reader to the plugin's `scribe` skill, which it lists as the product skill for this area.